**Giving Claude Code logs or metrics their own destination**

Logs and metrics from Claude Code don't have to share a collector address or protocol. To send logs to `http://localhost:4318/v1/logs` while metrics follow the general endpoint, set `OTEL_EXPORTER_OTLP_LOGS_ENDPOINT`; `OTEL_EXPORTER_OTLP_LOGS_PROTOCOL` changes their protocol. Metrics have the same pair, `OTEL_EXPORTER_OTLP_METRICS_ENDPOINT` (for example `http://localhost:4318/v1/metrics`) and `OTEL_EXPORTER_OTLP_METRICS_PROTOCOL`. All four override the general setting for their signal. From v2.1.217, a general endpoint or protocol set in managed settings causes a developer's corresponding per-signal overrides to be dropped.

```bash
export OTEL_EXPORTER_OTLP_LOGS_PROTOCOL=http/protobuf
export OTEL_EXPORTER_OTLP_LOGS_ENDPOINT=http://localhost:4318/v1/logs
```